# Two kinds of tag key, and the errors that belong to each

In the Claude Admin API, project tags (a beta feature) pair a tag key with a value on a project. A tag key either takes only the values on its list or takes any value. Four `400` errors, each identified by `error.details.error_code`, make sense once you know which kind of key you are working with.

**Keys that take only listed values.** A value must be active on the list before a project can use it. Sending one that isn't active produces `tag_value_not_on_list`. If the value was never listed, add it. If it was listed and then archived, an owner has to restore it. The list also has a limit on active values, and `too_many_listed_tag_values` reports that the list has reached it. An owner can archive values in claude.ai.

**Keys that take any value.** There is no step in which you add a value first. You can neither list the values of such a key nor add to them, and `tag_key_not_list` is the error that says so. Set the value on the project and skip the adding. "Any value" has an exception, however: the key keeps a list, and a value that is archived on that list is refused with `tag_value_archived`. The fix is to pick a different value.

An archived value therefore surfaces under two different codes. With a list-only key, you see `tag_value_not_on_list` and ask an owner for a restore. With an any-value key, you see `tag_value_archived` and change what you send.